**When to pass `version` to `agents.update`**

`version` is the optional concurrency key on the Claude Managed Agents `agents.update` call (beta header `managed-agents-2026-04-01`). Supply the agent's current version when concurrent writers are possible: a mismatch returns a 409, so every successful update starts from a known state. Omit it when a single flow owns the agent, such as a CI job that syncs checked-in agent definitions. An update without the key applies unconditionally, and the server increments the version.